**Our app feels sluggish while it waits on Claude. I've been treating model choice as purely a question of answer quality. Could it matter for response time too?**

Yes. Choosing the appropriate Claude model is one way to reduce latency, meaning the time you wait for a response. Anthropic offers different Claude models with varying capabilities and performance characteristics, so the selection balances three things: speed, intelligence and cost. The evaluation set in the Claude Cookbook's Retrieval Augmented Generation guide (July 2, 2024) makes this point.

For a sluggish app, work out how much intelligence the task needs and what it can cost, then pick the model whose balance of the three fits those needs.